A grants coordinator at a university institute submitted a request for free Claude API credits on behalf of an interpretability team. Used to funders who send a decision letter either way, she has set a weekly reminder to chase Anthropic for a reply.

Those reminders are unlikely to produce one. Anthropic's External Researcher Access Program, which offers free API credits for AI safety and alignment research, takes in thousands of applications each month. To keep this free, high-volume program sustainable, Anthropic does not respond individually to every applicant. It also reserves the right to reject submissions for any reason, without explaining each decision.

She can replace the weekly chase with one check. Submissions are evaluated on the first Monday of each month, and approved applicants are notified promptly afterward. Hearing nothing means the application was not approved.